**/research-synthesis and /design-handoff**

`/research-synthesis` and `/design-handoff` are two skills that come with the Design plugin for Claude Cowork. The first, `/research-synthesis`, takes interview transcripts and clusters them into themed findings, pulling supporting quotes for the themes. The second, `/design-handoff`, works on a design and turns it into a developer handoff spec. Both become available by adding the Design plugin.